Going ahead with a release that is 4+ months old is one way to end up analyzing stale earnings. Others are taking the first release that turns up without looking at its date, failing to compare that date with today's, assuming from expectations that something like "Q3 2024" is the newest quarter, and drawing on training data without running a search. Anthropic's earnings-analysis skill, in the anthropics/financial-services repository, names these in its workflow as common mistakes for Claude to avoid.